**Seeing what Claude is reading and what it has made so far**

Midway through a reconciliation in Claude Cowork, Priyanka, a property manager, keeps opening her file browser to see whether anything new has appeared. She also can't tell whether Claude is working from the checking account export or from another file in the folder.

The sidebar in Cowork, the workspace in Claude, answers both questions with two panels.

The **Outputs** panel shows the files Claude creates as they are generated. When Claude produces a journal entries spreadsheet, for example, it shows up there.

The **Context** panel shows which source files Claude is referencing. Priyanka can look there to confirm that Claude is using the bank statement and account list she intended.

Watching the two panels lets her track progress from inside Cowork: Context for what goes in, Outputs for what comes out.